At two in the morning, the on-call engineer for a ferry ticketing service needs to know whether anyone edited the booking assistant that evening. The team's handwritten change log stops three weeks ago, and a terminal printout with numbers and timestamps would answer the question.

The assistant is a Claude Managed Agents agent, and each update that changed it created a new version. The Anthropic Go SDK lists those versions with `client.Beta.Agents.Versions.ListAutoPaging`, which takes the agent ID and an empty params struct and returns an iterator:

```go
iter := client.Beta.Agents.Versions.ListAutoPaging(ctx, agent.ID, anthropic.BetaAgentVersionListParams{})
for iter.Next() {
    version := iter.Current()
    fmt.Printf("Version %d: %s\n", version.Version, version.UpdatedAt.Format(time.RFC3339))
}
if err := iter.Err(); err != nil {
    panic(err)
}
```

`iter.Next()` drives the loop and `iter.Current()` yields each entry. `version.Version` gives the number, and `version.UpdatedAt` is formatted as an RFC 3339 timestamp with Go's `time` package. The final check reports any failure during the listing.